**Why a project's figure can omit related work**

A project's row may not include everything done in connection with it. Messages in a project chat are counted under the project, but a share of the cost of a claude.ai Research run isn't. Some Claude Code or Cowork usage on someone's own computer is left out too when that person can't open the project, which might be deleted, another person's private project, or outside the organization. Look for these amounts in the rows with no project ID of a Usage and Cost Analytics API report grouped by project and project tag (beta).